Rules such as where files belong or what every pull request has to contain don't need repeating in each bug-fix request. A team can teach these repository conventions a single time, and Claude can apply them whenever it works in the same repository again. Making conventions stick like this is supported by Claude Tag, through which a team asks Claude for work in its channel threads.